The `design-email` skill is part of Email Design & Copy - Automations.app, a plugin in the Claude marketplace. Given a website URL and an optional brand kit, it produces a complete branded email made up of a subject, a preheader, copy, downloadable responsive HTML and plain text. Its description suggests it for uses such as new email templates, newsletters and announcements.